**Briefing: fabricated references and Scholar Sidekick's verifyCitation tool**

**The problem.** The Claude marketplace listing for Scholar Sidekick, an MCP plugin for scholarly references, cites Topaz et al. (Lancet 2026) on AI-driven citation fabrication. As the listing reports the study, 1 in 277 biomedical papers in early 2026 contained at least one fabricated reference.

**The pattern.** The listing says that the dominant form of fabrication Topaz et al. documented was a real DOI paired with an invented title. A DOI is one of the identifiers used to point to a scholarly work.

**Why resolution misses it.** Identifier resolution looks up the record behind an identifier. In this pattern the DOI is real and the false part is the title attached to it, and the listing states that simple identifier resolution cannot catch it.

**The tool.** Scholar Sidekick's `verifyCitation` was built to detect this pattern. It cross-checks the title as cited against the record resolved at the cited identifier, so the comparison involves both parts of the reference.

**A separate question.** Whether a work has been retracted or corrected is handled by a different tool. `checkRetraction` takes a single citation and surfaces retractions, corrections and expressions of concern, drawing on data from Crossref / Retraction Watch. Of the two, `verifyCitation` addresses whether the cited title belongs to the cited identifier, and `checkRetraction` addresses whether such notices exist for the work.